**`oidc.use_proxy` on the Claude apps gateway**

`oidc.use_proxy` controls the route of a Claude apps gateway's discovery, JWKS, token, and userinfo requests to the identity provider (IdP) when `HTTPS_PROXY` is set. By default they go direct. With `oidc.use_proxy: true` (v2.1.227 or later), they `CONNECT` through the proxy to the checked IP address, or to the hostname if you connect by hostname (`CLAUDE_GATEWAY_IDP_CONNECT_BY_HOSTNAME=1`, v2.1.331 or later). Under proxy-only egress (v2.1.277 or later), the gateway hands the proxy the unresolved IdP hostname unless `oidc.use_proxy: false` keeps an internal IdP direct.